A marketer drafting a headline can start from one of seven fill-in patterns. Two promise an outcome: "How to [achieve result] [without common obstacle]" and "[Number] [adjective] ways to [achieve result]". Two set up a contrast: "[Do this], not [that]" and "Why [common belief] is wrong (and what to do instead)". The other three name a topic: "The [adjective] guide to [topic]", "What [impressive result] taught us about [topic]" and "[topic]: what [audience] needs to know in [year]". These are the headline formulas of the content-creation skill in Anthropic's marketing plugin.